Someone who wants to check a brand name against existing trademark records while working in Claude can do so through a connection to Haloo. The connection supports trademark clearance workflows and offers a full clearance search for conflicting marks directly in Claude. In the Claude marketplace it is listed under the name Haloo Trademark Clearance, with an "Add to Claude" link.